**Recipe: three derived columns for a Claude API token log**

A log of Messages API calls becomes more useful once each row separates total input from the input that counts toward ITPM, the input tokens per minute limit. This Python helper takes the three reported token counts as plain numbers.

```python
def derived_columns(input_tokens, cache_creation_input_tokens, cache_read_input_tokens):
    total = cache_read_input_tokens + cache_creation_input_tokens + input_tokens
    counted = input_tokens + cache_creation_input_tokens
    cached_share = cache_read_input_tokens / total
    return total, counted, cached_share
```

**`total`.** All three fields must be added, because `input_tokens` holds only the tokens after the last cache breakpoint. A 200k-token cached document plus a 50-token question logs `input_tokens: 50`, while `total` comes to 200,050.

**`counted`.** The default ITPM limit is cache-aware. Tokens written to the prompt cache count, tokens after the last breakpoint count, and tokens read from the cache do not. Sum this column per minute and compare it with your ITPM limit.

**`cached_share`.** The higher this value, the more input fits under the same limit. At an 80 percent cache hit rate, a 2,000,000 ITPM limit could carry 10,000,000 input tokens per minute: 2M uncached plus 8M cached. The cached part is billed at the cache read rate, a fraction of the base input price. To raise the share, cache content that repeats, such as tool definitions, conversation history, large context documents, and system instructions and prompts.

**Where the reference numbers live.** The Claude Console's Usage page (`platform.claude.com/spending/api-usage`) is the place to monitor cache hit rate while tuning. Current limits appear on the Rate limits page (`platform.claude.com/spending/rate-limits`). A script can read those limits, or set workspace limits, through the Rate Limits API.